A reviewer reads a colleague's write-up of a subscription business and finds a single total revenue figure, with nothing on how it compares with earlier periods or which part of the business produced it. She needs a list of what is missing. The content checklist in the earnings-analysis skill's best-practices guide, found in the earnings-reviewer plugin of Anthropic's anthropics/financial-services repository, provides it.

Each key metric, such as revenue, earnings per share (EPS) and margins, should be analyzed, and all key metrics should be discussed with year-over-year (YoY) comparisons. Quarter-over-quarter (QoQ) comparisons are included where relevant, so they are conditional while the yearly ones are not. The checklist also calls for segment, geographic or product breakdowns, and for analysis of operating metrics such as customers, average revenue per user (ARPU) and units.